**Where do my standing instructions go in a Claude Messages API call? I was about to paste them into the first user message.**

There is a separate place for them. A request to `POST /v1/messages` can carry the system prompt in a top-level `system` field, next to `messages`, written as an array of text blocks. Each block has a `text` value and `"type": "text"`. The beta API reference example uses it to give `claude-opus-5-5` a date:

```json
{
  "max_tokens": 1024,
  "messages": [{"content": "Hello, world", "role": "user"}],
  "model": "claude-opus-5-5",
  "system": [
    {"text": "Today's date is 2024-06-01.", "type": "text"}
  ]
}
```

In a single-quoted curl `-d` body, the apostrophe needs shell escaping, so the example writes `Today'\''s date is 2024-06-01.`